**Q: New to this. My MCP client registers itself with the auth server automatically. Can I skip `application_type`?**

No. The 2026-07-28 revision of the Model Context Protocol (MCP) specification required MCP clients to specify an appropriate `application_type` during Dynamic Client Registration, the OAuth 2.0 protocol by which a client registers itself with an authorization server. The purpose, from SEP-837, is to avoid OpenID Connect redirect URI conflicts. Note also that the same revision deprecated Dynamic Client Registration as a registration mechanism in favor of Client ID Metadata Documents. It remains available for backwards compatibility with authorization servers that do not support those documents, and when you use it, include `application_type`.